**Question:** Tunnel's archived. What's the exact Helm teardown for a compromised Claude Enterprise MCP tunnel stack?

**Answer:** Run these in order, only after an Owner has archived the tunnel; they cut open calls:

```bash
kubectl delete deployment,replicaset -n mcp-tunnel -l app.kubernetes.io/instance=mcp-tunnel --cascade=orphan
kubectl delete pod -n mcp-tunnel --grace-period=1 \
  -l app.kubernetes.io/instance=mcp-tunnel,app.kubernetes.io/component=gateway
helm uninstall mcp-tunnel -n mcp-tunnel
kubectl -n mcp-tunnel get pods
```

Two adjustments apply to other tools. With Argo CD, turn off automated sync before running anything. With Argo CD or `kubectl apply` (Kustomize included), drop the `helm uninstall` line. An install with another name uses that name in place of `mcp-tunnel`. If the final command still lists a tunnel pod that shouldn't be there, run the commands again.